One number has counted background work in Claude Code since release 2.1.329. Shells, monitors, MCP calls, agents, workflows and scheduled tasks all go into that figure, which appears both as the footer's background count and in the header of `/tasks`. To stop a scheduled task of this session, a `/loop` wakeup, the goal or a fork of this conversation, a user opens `/tasks`, where 2.1.329 began listing those items, and presses x, which asks before stopping.